**Q: The droplinked plugin for Claude is just one product search tool, correct?**

No. The droplinked plugin in the Claude marketplace lists seven tools:

- `find_inventory`
- `find_merchant`
- `get_feed`
- `find_affiliate_programs`
- `verify_brand_attestation`
- `get_brand_attestation_status`
- `get_trust_fabric_stats`

Three of the names start with `find_` and refer to inventory, merchants and affiliate programs. Two refer to brand attestation: `verify_brand_attestation` and `get_brand_attestation_status`. The remaining two are `get_feed` and `get_trust_fabric_stats`. According to the listing, the plugin is for discovering and verifying products across droplinked's KYB-attested merchant network, and it is described there as read-only agentic-commerce discovery.